A bike-rental company's trip-planner bot reaches Claude through Amazon's `bedrock-runtime`. A contractor has two jobs: decide which endpoint the bot should call, and add a Claude API capability that she saw demonstrated elsewhere.

The `bedrock-runtime` route is the Amazon Bedrock integration that Anthropic documents as legacy, at `https://platform.claude.com/docs/en/build-with-claude/claude-on-amazon-bedrock-legacy.md`. Its SDK client is `AnthropicBedrock`, which is a different class from the `AnthropicBedrockMantle` client of the other Bedrock integration.

Both jobs start on that page. The route has global endpoints and regional endpoints, and the page describes both along with the model IDs and the client for each language. It also lists the features that this route does not support. The contractor looks for the new capability in that list before estimating the work, since a demonstration on another route proves nothing about `bedrock-runtime`.